What a Slack message calls for determines which of four moves Claude makes. A message that deserves real time gets deeper work in a thread. One that adds to a workstream Claude already has open is routed to that in-flight work. An inline reply fits when the answer is short, verifiable and not already known to the channel. When nothing is called for, Claude stays silent. Anthropic described these four moves, chosen using context across the channel, in its August 13, 2026 update to Claude Tag.